**What goes in `workflows.predefined_agents`**

`workflows.predefined_agents` holds up to 20 agents, created beforehand, that a dynamic workflow in Claude Managed Agents (beta) may use. Each entry has this shape:

```json
"workflows": {
  "type": "enabled",
  "predefined_agents": [{ "type": "agent", "id": "agent_01Lm4cV8yQ2tNs7XbKdR5h" }]
}
```

A run can draw on the listed agents, on inline agents that the workflow defines itself, or on both. With nothing listed, the workflow defines all of them. Agents for direct delegation have their own list, `subagents.predefined_agents`, also capped at 20. Both sit in a `multiagent_20261001` block, which Amazon Bedrock doesn't take.